**Provider-block credentials outrank the environment in Anthropic Terraform**

`api_key`, `auth_token`, and `profile`, when written in the Anthropic Terraform provider block, win over all environment variables. With none of the three present, the provider works down this list and stops at the first credential found:

1. `ANTHROPIC_API_KEY`
2. `ANTHROPIC_AUTH_TOKEN`
3. the profile that `ANTHROPIC_PROFILE` names
4. the federation environment variables
5. the active profile